An office manager is planning year-end presents: gift cards for most of the staff, and a small gold bar for a colleague who is retiring. He has a shopping rewards add-on in Claude and wonders whether it can earn something back on these purchases.

If the add-on is Paybooc, the answer is no for both. Paybooc is a Claude marketplace plugin that provides Paybooc Shopping Rewards links and reward rates for partner online stores, and its listing states: "It is not used for cash-equivalent items such as gift cards or precious metals." Gift cards and gold each match one of those two examples.

The words "such as" show that the exclusion covers cash-equivalent items as a category. If he picks ordinary products, such as headphones, he can give Paybooc the product name, with eligibility and payout following partner terms.